**Knowing whether a Zoom Video SDK web session is connected**

Four states describe an app's link to a session in the Zoom Video SDK for Web. `'Connected'` means the app has joined successfully, `'Reconnecting'` means the connection was lost and is being retried, `'Closed'` means the app is disconnected, and `'Fail'` means the connection failed. These values arrive in the `state` field of a payload that also carries a `reason`. The event that delivers them is `connection-change`, and the Zoom plugin's event-handling guide says that handling it is required.

```javascript
client.on('connection-change', (payload) => {
  const { state, reason } = payload;
  // state: 'Connected', 'Reconnecting', 'Closed' or 'Fail'
});
```